When may a company start the later setup steps? Take a team on Claude Models on Google Cloud (Anthropic managed) whose admin finished with the terms this morning. It still can't proceed on that basis alone, and a team on Claude Platform on AWS would be in the same position. What it is waiting for is word from its Anthropic account team that the organization can offer Enterprise Frontier Safeguards (EFS) to its customers. That confirmation opens the remaining steps.